**Where does the closing checklist in corporate-legal get its items, and does someone have to keep adding consents by hand?**

The checklist starts from the purchase agreement and then maintains itself. In Anthropic's Corporate Counsel Plugin (`corporate-legal`, in the claude-for-legal repository), the closing checklist initializes from that agreement and self-updates as diligence surfaces consents that are required. The closing-checklist skill belongs to the M&A module and ingests from both diligence and schedule builds. To see what is blocking the closing and what is on the critical path, run:

```
/corporate-legal:closing-checklist
```

Like every output of the plugin, the checklist is a draft that a lawyer reviews and verifies.